# Worked example: running the quick probes on a Windows Video SDK app

Suppose a developer has a misbehaving Zoom Video SDK app on Windows and opens the preflight runbook from the Zoom plugin in anthropics/knowledge-work-plugins. The runbook offers three quick probes, which are short tests, and a decision tree that links symptoms to likely causes.

**Probe one asks whether token issuance and the join flow succeed once, end-to-end.** On the first attempt the join fails immediately. The decision tree attributes that symptom to an invalid or expired token or to a session field mismatch. The developer finds an expired token, fetches a new one and joins.

**Probe two asks whether audio/video publish-subscribe operations complete with the expected callbacks.** Here the media state gets stuck. According to the decision tree, the cause is likely either a listener binding or ordering issue or a permission or device problem. The developer also rereads the runbook's state-handling rules: key participant state by user/session IDs, reconcile subscribe/unsubscribe transitions across video, audio and share streams, and treat reconnects and device changes as first-class state transitions. After a listener ordering fix, the callbacks arrive.

**Probe three asks whether leave/rejoin works without leaked listener or stream state.** It passes.

One branch of the tree went unused in this example. Had the app started behaving inconsistently after an update, the runbook would have pointed the developer to a version mismatch between the wrapper and the native SDK.